**Narrowing sources for the second half of a task**

After broad background research, a developer may want an agent to consult only `docs.example.com` for the remaining work. Claude Managed Agents (beta) permits this change inside the existing session. Wait until the session is idle, then update the session's tools so that the `web_search` or `web_fetch` entry carries the new `allowed_domains`. Everything the tool does for the rest of the session follows the replacement list. A `blocked_domains` list can be swapped by the same procedure.